Elena's web agency starts a fresh GitHub repository for each client, and every few days someone messages her because Claude can't see the newest one. She keeps a reminder to add them by hand. A Claude Tag bundle, which gives a group of Slack places the same set of repositories, can cover them all with one choice.

In the bundle, under **What's in it**, Elena clicks **Add** and chooses **Repository**. She skips the search and selects the **Every repository in** option for the agency's GitHub account. That option grants every repository in the account's GitHub App installation, including ones added later. She clicks **Add**, then confirms with **Connect all**, which this option requires.

Repositories granted through **Every repository in** are always **Read and write**, so this option can't be used to give read-only access.